**Q: What does Prosper Global see as the main work in rolling Claude out to its feedback staff?**

Training people. Nayid Orozco, AI Solutions and Delivery Manager at Prosper Global, said the rollout of Claude in CARM, the organization's Community Accountability Reporting Mechanism, "is less about the technology and more about people." The training is aimed at focal points, Prosper Global's term for the staff member who handles feedback in a country. Orozco said it means teaching them "how to prompt and, just as importantly, how to sanity check what comes back." At the time of the Claude for Nonprofits case study, the team was expanding its use of Claude only as testing gave it confidence.